Dana runs a small roofing company and keeps her leads in GoHighLevel. On busy weeks, quote requests pile up and she loses track of which homeowners have had an answer. She wants drafts written for her, but she doesn't want a message going out that she hasn't read.

Lead Follow-Up for GoHighLevel, a plugin from MakeBox listed in the Claude marketplace, is built for this job. It shows which GoHighLevel leads are waiting for an answer and prepares a ready SMS or email for each one. Sending depends on the user's decision: only the messages the user approves are sent.

To start, Dana opens the plugin's listing and selects "Add to Claude". She can then ask who is waiting, read the draft for each homeowner, and approve the ones she wants sent.